Whether a model takes the older desktop-control tool can depend on the platform. Claude Opus 5.5 on the Claude API returns a 400 error for earlier computer use versions, yet on Amazon Bedrock it accepts one, as do Claude Fable 5.2, Claude Mythos 5.2, Claude Sonnet 5.5, and Claude Haiku 5.5. The version is the beta `computer_20251124`, enabled by `computer-use-2025-11-24`. That string normally travels as a beta header, but callers of the InvokeModel API (`bedrock-runtime`) put it in the body, inside the `anthropic_beta` array.